**Starting from an empty `.ts` file. What goes at the top so Claude can stream and call my functions? I tried `client.messages.toolRunner` and got nowhere.**

The tool runner belongs to the beta namespace, so the call is `client.beta.messages.toolRunner(...)`. Three imports cover the program: the Anthropic client, the `betaZodTool` helper for defining tools, and Zod for their input schemas.

```typescript
import Anthropic from "@anthropic-ai/sdk";
import { betaZodTool } from "@anthropic-ai/sdk/helpers/beta/zod";
import { z } from "zod";

const client = new Anthropic();

let runner = client.beta.messages.toolRunner({
  model: "claude-opus-5-6",
  max_tokens: 64000,
  tools: [getWeather], // built with betaZodTool
  messages: [{ role: "user", content: "What's the weather in Paris and London?" }],
  stream: true,
});
```

Note that `betaZodTool` comes from the `helpers/beta/zod` subpath rather than the package root. Setting `stream: true` makes each runner iteration yield a stream of events.